# Prefer and avoid: three habits for code that uses the Anthropic PHP SDK

**Reading Claude's reply**

Avoid assuming that a fixed position in `$message->content` holds text. After `$message = $client->messages->create(...)`, prefer searching the content by class:

```php
$textBlock = array_find($message->content, static fn ($block): bool => $block instanceof \Anthropic\Messages\TextBlock);
echo $textBlock?->text;
```

The callback accepts an `\Anthropic\Messages\TextBlock` instance, and the null-safe `?->` reads `text` only when the search produced one.

**Creating value objects**

Value objects are SDK classes that carry data, such as `Base64ImageSource`. Prefer the static `with` constructor and named parameters, which is the recommended form. In the first line below, the ellipsis marks additional arguments. The builder in the second line is also provided.

- Recommended: `Base64ImageSource::with(data: 'U3RhaW5sZXNzIHJvY2tz', ...)`
- Available: `(new Base64ImageSource())->withData('U3RhaW5sZXNzIHJvY2tz')`

A builder found in existing code is valid, so there is no defect to report. New code can default to `with`.

**Sending requests with an organization-scoped key**

Avoid leaving the workspace unstated when the Claude API key is a personal or service account key scoped to the organization. Such requests need the `anthropic-workspace-id` header, set to the workspace ID. The PHP SDK includes a per-request option for selecting the workspace. Before swapping one credential for another, check the new key's type and scope, and keep in mind that API keys are not the only route: Workload Identity Federation is among the authentication options.